`client.beta.sessions.create(...)` in the Python SDK starts a Claude Managed Agents (beta) session, including one for a multiagent coordinator that delegates to other agents. The call below passes the agent's ID, the environment's ID, `async_tools` set to enabled, and a budget. The budget amount is in cents, so `"2500"` limits the session to $25.00.

```python
session = client.beta.sessions.create(
    agent=agent.id, environment_id=env.id, async_tools={"type": "enabled"},
    budget={"type": "limit", "max_list_cost": {"amount": "2500", "currency": "USD"}},
)
```